Every transparency log endpoint in the Compliance API requires the same scope as the Activity Feed, including those that return hashes and proofs. The reason is that part of this beta surface exposes event plaintext: it returns each Access Transparency event's canonical bytes. That plaintext is found in the log's entry bundles, read through `GET /v1/compliance/transparency_log/tile/entries/{index}`.